# Design note: controlling releases of our plugin in Anthropic's directory

**Goal.** We want to decide deliberately when a new version of our plugin reaches users of Anthropic's directory. All controls below are in the developer portal at claude.ai/directory/manage.

**Choice 1: branch or tag.** A submission tracks one branch or tag, which is where the directory looks for new versions. With a branch, we merge and the directory picks up the commit and checks it. With a tag, we release by changing which tag is tracked. In both models, if `plugin.json` sets `version`, we raise it each release.

This choice is reversible. We edit **Tracked branch or tag** on the **Settings** tab and select **Save**, and the newest commit there is scanned as a new version. Three effects matter:

* The version that is already live stays up.
* A publish request that is still waiting gets canceled.
* The change isn't possible while the plugin is with a reviewer, which also blocks a tag-based release during that time.

**Choice 2: auto-publish.** Auto-publish lets later passing versions go live by themselves. We set it at submission with **Auto-publish passing versions** on the **Review and submit** step, and we can change it later with **Publish new versions automatically** on the **Settings** tab. Anthropic can change the publish setting applied to a plugin, so we turn auto-publish off ourselves.

**Choice 3: repository and folder.** This one is fixed. After submitting, a submission's repository and folder can't be changed, and listing the plugin from another location takes a new submission.

**Decision.** Settle the repository layout before submitting, track a branch, and keep auto-publish off.